**Rolling back a bad release without inventing a higher number**

On Monday, Kenji released version 2.0.0 of his logistics team's plugin, and by noon it was clear that a slash command was broken. He wants to restore 1.9.0. His plan was to relabel the old files as 2.0.1, on the assumption that only a higher number would reach anyone.

The relabeling is unnecessary. The plugin is deployed to Claude Desktop on 3P through `org-plugins/`, the system-wide directory for organization plugins, where the `version` string in the plugin's `version.json` triggers updates. Users get a changed plugin at their next launch even if the new version is lower than the previous one.

Kenji copies the 1.9.0 files back into the plugin's folder and sets `version.json` to the true number:

```json
{"version": "1.9.0"}
```

His teammates receive the older, working plugin the next time they launch Claude Desktop.